**A control from the feed isn't in the results**

*I join attestation activities to Security posture results on the control identifier, and one row has no match. Bug on my side?*

Not necessarily. The Security posture results endpoint can omit a control that an Activity Feed activity names, so your join has to tolerate unmatched `control` values. Keep the activity instead of dropping it or failing the job.

The two serve different purposes in the Compliance API. `org_security_control_attestation_updated` activities are a history of attestation changes, and that history has gaps. For the current results of your organization's security controls, use the results endpoint rather than inferring them from the latest activity.